The hosting plan behind a wedding-planning app caps request bodies, and the developer cannot raise the cap. Whenever planners upload several large venue brochures to Claude, screening stops for everyone's prompts too.

The company uses Inference hooks, a Claude Enterprise feature that asks its AI security server to allow or deny requests, with file checks (beta) and **Send file content** turned on. The server refuses the large bodies, and an HTTP `413` answer is a failure. Repeated large uploads can therefore trip the circuit breaker, which stops enforcement after sustained server failures. Prompts and files then fail or go uninspected, depending on the **Failure handling** setting.

The preferred fix is making the server accept the full request size. Since this host can't, the developer should lower **Largest file size (MB)** so that file frames, the file-check requests sent to the server, stay under what it accepts.